An escape-room design tool shows a "working it out" badge and running text for its main agent. The designers want the same two signals for the helper agent that writes riddles, and the developer expects to need a second parser.

One parser is enough. In a multiagent Claude Managed Agents session (beta, header `managed-agents-2026-04-01`), every session thread has its own event stream, and it takes the same `event_deltas[]` query parameter as the session-level stream. The accepted values are also the same, `agent.message` and `agent.thinking`; anything else returns a 400.

```text
GET /v1/sessions/{session_id}/threads/{thread_id}/stream?event_deltas%5B%5D=agent.message&event_deltas%5B%5D=agent.thinking
```

The preview events, `event_start` and `event_delta`, have the same shape on both kinds of stream. For `agent.thinking`, only `event_start` is sent, with no deltas after it, which suits the badge. For `agent.message`, deltas carry the riddle text as a best-effort preview until the buffered message arrives.